# Decision guide: What to delegate to AI and what to keep

Claude Academy, Anthropic's AI education offering, encourages learners to ask which tasks should be delegated to AI in the first place and which should stay with them. Anthropic wrote on August 20, 2026 that most AI instruction focuses almost exclusively on the conversation with an agent, and that the moments around that conversation matter just as much. The questions below draw on its examples.

**Start from the problem.** Claude Academy is organized around problems faced at work and in life, not simply around products and features. This follows Anthropic's principle that AI education should increase human agency. Name the problem first, then break it into tasks.

**Is part of the work sensitive?** You may want to write that part yourself. Anthropic's example is drafting the sensitive parts of a memo while AI puts together the summary slides.

**Is it exploration or a final check?** You may want Claude's help with exploratory data analysis while doing the final checks yourself.

**Does the task use a skill that matters to you?** Keep practicing it. Claude Academy's materials encourage mindfulness about this to prevent skill atrophy. Its legal use case collection, for example, teaches Claude and also gives learners a chance to reflect on which tasks should remain theirs.

**What could delegation gain?** Anthropic lists potential benefits of AI that include reducing manual work, unlocking new ways of working, and upskilling in new areas. It argues that AI education helps people pursue these while mitigating some of the risk, accomplish more, and make informed decisions about how AI appears in their workplaces and communities. It also says the need to understand safe and effective use grows more urgent as model intelligence evolves.